# How Claude Code 2.1.251 Decides Which Model Runs

Claude Code, Anthropic's agentic coding tool, changed four rules about models in version 2.1.251.

**The plan default.** Seat-based Enterprise subscriptions moved to Opus 5 as their default model in this release, which brought them in line with the other premium plans.

**The subagent model.** A subagent is a worker running inside a Claude Code session. Before 2.1.251, the environment variable `CLAUDE_CODE_SUBAGENT_MODEL` overrode every other choice of subagent model. The release turned it into a default. Two more specific choices take precedence over it: the `model:` field in an agent definition, and a model named explicitly when the subagent is spawned. The later version 2.1.257 added `CLAUDE_CODE_SUBAGENT_MODEL_FORCE`, which applies `CLAUDE_CODE_SUBAGENT_MODEL` (or the main model) to every subagent and ignores both kinds of override.

**The effort level.** The `/effort` command began saving the default effort level separately for each model. A developer who picks a level on one model, switches to another and then returns finds that the first model has kept its own setting.

**The commit trailer.** When the active model is not a recognized Claude model, the default trailer on commits became:

```
Co-Authored-By: Claude Code
```

A third-party model reached through a custom `ANTHROPIC_BASE_URL` is the example that the changelog gives for this case. The trailer then credits the tool by name, and the change is limited to sessions whose active model is unrecognized.